Tomás coordinates a community choir and stores members and concert ticket sales in Zite. Ahead of a committee meeting he has four questions: who sings tenor, how many members there are, what one particular member's entry says, and how ticket sales look in summary. He wants answers without changing anything.

The Zite plugin for Claude, found in the Claude marketplace, lists four tools for reading and analyzing records, the individual entries in a table: `query_records`, `count_records`, `get_record` and `aggregate_records`.

Their names line up with his questions. Finding the tenors is a query, which points to `query_records`. The membership total points to `count_records`. One member's entry points to `get_record`. The sales summary is an aggregation across many records, which points to `aggregate_records`. Writing records is handled by separately listed tools, such as `update_record`.